Login, logout, sessions and protected routes are the four pieces of authentication that one Claude marketplace plugin says it guides developers through. The plugin is Auth0, and its listing states that the guidance relies on current SDK (software development kit) patterns for Auth0. A developer adding Auth0 to an app would, by that claim, be led through each of these four areas.